**Q: We run our CI on GitHub Actions, and a teammate told me the Anthropic Terraform provider docs use it as their sample trusted identity provider. Is that right, and what does it look like?**

Your teammate is right. The example usage for `anthropic_federation_issuer`, the resource that registers an external OIDC identity provider, sets up GitHub Actions:

```terraform
resource "anthropic_federation_issuer" "example_federation_issuer" {
  issuer_url = "https://token.actions.githubusercontent.com"
  name       = "github-actions"
}
```

It sets only the two required arguments. The `issuer_url` is `https://token.actions.githubusercontent.com`, the value that a token's `iss` claim has to match exactly, and `github-actions` is the slug that names the issuer within the organization.